Halima has a spreadsheet of four AWS accounts behind a sports-league statistics bot on Amazon Bedrock, and a column headed "connect from which side?" that is still blank. She is preparing to attribute Claude requests to each league with Claude Platform user profiles, which requires linking every ID-sending AWS account to the organization that creates the profiles.

The starting point depends on what each account needs. For an account where Enterprise Frontier Safeguards or zero data retention (ZDR) is wanted, the link must always be started from AWS, and the Anthropic account team explains how. Every other account is linked from the Verification Portal, and afterward Halima tells her account team which accounts she linked.

She should decide this per account before starting, since she can't unlink an account herself.